**`open(..., "rb")` and `.decode("utf-8")` when preparing an image for Claude**

`"rb"` and `.decode("utf-8")` are the first and last steps of preparing a local picture for the Claude API in Python. The `"rb"` mode opens the file in binary. `base64.standard_b64encode` then encodes what `f.read()` returns, and `.decode("utf-8")` converts the encoded result to a string. That string is the value for the `data` field of a base64 image block, the content block that embeds a picture in a message.

```python
import base64

with open("image.png", "rb") as f:
    image_data = base64.standard_b64encode(f.read()).decode("utf-8")
```